Marisol runs a three-person web studio that builds booking sites for small clinics and gyms. A client has asked whether people who use screen readers or cannot use a mouse will be able to book a class. Her team already writes most of its code with an AI coding agent, and she wants to know whether there is a ready-made add-on that gives the agent accessibility abilities.

The Claude marketplace on claude.com lists a plugin for this: Axe Accessibility. Its listing describes it as "Deque's accessibility toolkit for coding agents." The page sits under the marketplace's plugins, at claude.com/marketplace/plugins/axe-accessibility, and offers an "Add to Claude" link. The plugin bundles the Axe MCP Server, which runs on the user's computer, with four skills for setting up, using, auditing and generating instructions.